Pend letter templates in the Prior Authorization Review skill, from the anthropics/healthcare repository, have two placeholders that approval and denial letters do not use. `[DOC_REQUESTS]` is replaced with a formatted list of required documentation. `[RESPONSE_DEADLINE]` is replaced with the date by which the information must be submitted, written in MM/DD/YYYY format.